**Q: Agency here. What report formats can OG Ads Manager give our clients?**

Reporting is handled by client-reporting, a component of the OG Ads Manager plugin for Claude that produces marketing reports with Opus Growth. The Claude marketplace listing names several outputs. One is a designed PDF that spans all connected platforms. Another is a live dashboard in Looker Studio, also called Data Studio. For Google Ads specifically, there is a shareable white-label page. The listing also mentions agency roll-ups. The platforms that the plugin supports include Google Ads, Meta Ads, Microsoft Advertising and LinkedIn Ads.